A fitness-coaching app connects Claude to two hosted tool servers. The exercise encyclopedia is open to anyone, while the workout-history server demands an OAuth sign-in. The developer considers building a proxy just to attach the credential.

No proxy is needed for that, because the MCP connector supports OAuth Bearer tokens for authenticated servers. The connector is a beta Claude Platform feature that connects the Messages API to remote Model Context Protocol (MCP) servers. The token goes in `authorization_token`, an optional string field of the `mcp_servers` entry, used when the server requires it:

```json
{
  "type": "url",
  "url": "https://example-server.modelcontextprotocol.io/sse",
  "name": "workout-history",
  "authorization_token": "YOUR_TOKEN"
}
```

The developer replaces `YOUR_TOKEN` with the OAuth token for the workout-history server. The encyclopedia's entry leaves the field out and keeps only `type`, `url` and `name`.